**Examples of Anthropic's consumer and commercial products**

Anthropic distinguishes consumer products from commercial products, and its guidance on the Data Processing Addendum (DPA) being part of the Commercial Terms of Service addresses only the commercial side. On the consumer side, which is covered separately, the examples are Claude Free and Claude Pro. On the commercial side, two products that Anthropic names as examples are the Claude API and Claude for Work.